**I'm writing an error parser for Claude Tag API channel setup. What does a failure body actually look like?**

Here is a channel setup error from the Claude Tag API, a beta limited to Claude Enterprise organizations. In this case, the model setting was refused:

```json
{
  "type": "error",
  "error": {
    "type": "invalid_request_error",
    "message": "settings.model: must be a model the organization is offered",
    "details": {
      "error_code": "slack_channel_set_up_settings_refused",
      "slack_channel_id": "slch_011CZkZmRt4vNq8sHbYw2KdX"
    }
  },
  "request_id": "req_018EeWyXxfu5pfWkrYcMdjWG"
}
```

The body follows the standard Claude API error shape. Read the specific code from `error.details.error_code`, and the ID of the newly set-up Slack channel from `error.details.slack_channel_id`. The `message` names the refused setting and the reason, while `request_id` sits at the top level. If your parser meets a code it doesn't know, handle that response by its HTTP status.